An `undefined` or `null` media stream in a Zoom Video SDK web app points to a timing mistake: the code requested the stream while the session join was still unfinished, or before it began. Putting the awaited join ahead of the request solves it. The method at fault is `client.getMediaStream()`, which the Zoom plugin's Video SDK troubleshooting guide says belongs after `join()`:

```javascript
await client.join(...);
const stream = client.getMediaStream();
```